# Session identity and resumption in the TypeScript Agent SDK

The Claude Agent SDK for TypeScript (`@anthropic-ai/claude-agent-sdk`) runs Claude Code sessions through `query()`, and several fields of its `Options` type decide which session a call belongs to.

**Naming a session.** The session ID is generated automatically unless you set `sessionId` to a UUID of your own. The separate `title` option gives the session a display title.

**Returning to a session.** Put a session ID in `resume` to pick that session up again. To re-enter at a particular point, set `resumeSessionAt` to a message UUID. When a session comes back through `resume` or `continue`, its persisted title wins over any `title` you pass, so retitling an existing session is a job for `renameSession()`.

**Discarding a turn.** In a truncating resume, a range of the session is discarded. The `resumeDropsTurn` option, which needs Claude Code v2.1.223 or later, accompanies `resumeSessionAt` and holds the prompt UUID of the turn you mean to discard. If the discarded range holds anything that can't be attributed to that turn, such as absorbed queued messages or task notifications, Claude Code refuses the resume, and the rejection message names the `--resume-drops-turn` flag. The pair is read only by Agent SDK and print-mode resumes.

**Resuming on another host.** The `sessionStore` option takes a `SessionStore` and mirrors session transcripts to an external backend, which lets a different host resume them. Its flush mode comes from `sessionStoreFlush`, an alpha option whose values are `'batched'` (the default) and `'eager'`. Without `sessionStore`, the flush option is ignored.